**No fallback to the profile for unset or unreachable console settings**

An unset console setting isn't filled in from the managed profile or from the profile's bootstrap server, and losing access to `api.anthropic.com` doesn't send Claude Desktop back to the profile's inference provider or server. This is how the app behaves on a device that has moved to the console's configuration and whose profile contains keys outside the app-behavior keys. Admins should set every value they rely on centrally, since telemetry, restrictions, the inference provider, and the keys for updates, the relaunch window, and re-checks all come from the Enterprise Admin Console.